Claude Sonnet 3.5 arrived on June 20, 2024 with Anthropic's description of it as "our most intelligent model yet," a claim that reflected Anthropic's lineup at that time. The launch covered the Claude API, Amazon Bedrock, and Vertex AI. An upgraded Claude Sonnet 3.5 followed on the Claude API on October 22, 2024, so the June date marks the original release and not the upgrade.